# Worked example: a Read-only repository that stays writable in Claude Tag

Priya, a Claude Tag admin, wants Claude to consult the `design-docs` repository in the #frontend channel without changing it. She uses a bundle, which grants its repositories to the places it applies to.

She opens a bundle that applies to #frontend. Under **What's in it** she clicks **Add** and chooses **Repository**. Her organization has two GitHub accounts linked, so she picks the **GitHub account** first, then searches for `design-docs` and selects it. (With no account linked, the dialog would read "Connect a GitHub account to your organization first.") In the menu beside the repository she selects **Read-only**, then clicks **Add**. Had the bundle already held `design-docs`, she would have opened the **⋮** menu on its row and selected **Read-only** there.

To confirm, she goes to **Claude's access > Channels** and opens the #frontend page. The **Claude's access** table there marks a repository **Read-only** when nothing applying to the channel gives Claude write access. `design-docs` carries no such mark.

The cause is a second bundle that also applies to #frontend. A colleague built it with **Every repository in** for the same GitHub account and confirmed it with **Connect all**. That option grants every repository in the account's GitHub App installation, including ones added later, so it covers `design-docs`.

A **Read-only** level takes effect only where no other grant allows writing. Coverage through **Every repository in**, or another grant at **Read and write**, leaves the repository writable in the channel, which is what happened in #frontend.